The **Select an organization** screen doesn't appear in every approval for Linked billing, the Claude API beta that lets a customer's organization pay for an app's usage. The approval page skips it when the person belongs to just one Claude Platform organization. An organization with only a Claude subscription isn't counted as a Claude Platform organization. Someone who belongs to several can get the screen even if only one is able to link, and in that case the list includes the organizations that can't link.